configure-site, a skill in the GitBook plugin for Claude, creates and maintains GitBook documentation sites end-to-end. It designs a site's structure from source content, scaffolds a Git monorepo and sets up the remote on GitHub or GitLab. The skill also drives the GitBook API, using either REST or MCP.